**Worked example: a morning of email with sensitivity label blocking on**

Dana's company has blocked one Microsoft Purview sensitivity label, "Launch Plans," using Claude's sensitivity label blocking (beta, Enterprise plans). She works her mailbox through Claude's Microsoft 365 connector.

She first asks Claude to list a mail folder. Messages labeled "Launch Plans" are left out, along with any message whose label can't be determined. Searching a mail folder or a shared mailbox filters the same way.

Next she requests a search of her whole mailbox. This kind of search, like a search of SharePoint and OneDrive, drops blocked items when Microsoft's search index holds the label, so the filtering depends on the index. A OneDrive or SharePoint folder listing behaves differently again: it names blocked files, though Claude can't open them.

Dana then points Claude at a labeled message. Claude gets a notice in place of the content, and the same happens for any attachment on that message.

She asks Claude to move a six-message thread, of which one message is labeled. The entire move is refused, because a single blocked email refuses an action covering a thread or several emails. Replying, forwarding, changing, sending, and deleting are also refused for an email or draft whose label is blocked or can't be determined.

Her last request concerns an unlabeled email with two attachments. One is an Excel workbook labeled "Launch Plans," which the connector refuses to open although the email isn't blocked; Word, PowerPoint, and PDF attachments follow that rule too. The other is a password-protected PDF. It is refused regardless of its label, as an encrypted Office attachment would be.